Professor Okafor runs a marketing capstone. She gives students a list of separate tips for using AI, and they treat it as a checklist of unrelated items. Their big-picture decisions and their hands-on work with the chatbot never seem to inform each other.

The Claude Academy course Teaching AI Fluency, which builds on the 4D AI Fluency Framework, has a learning outcome for this problem. It shows educators how to teach two loops: the Delegation-Diligence loop and the Description-Discernment loop. The course presents them as connected strategic and tactical processes. Professor Okafor can take the course and reorganize her capstone around those two loops, teaching them together in place of her list of tips. The course covers foundational concepts only lightly, so she should complete AI Fluency: Framework & Foundations first for deeper understanding.